**Checklist check:** to run the Anthropic Java SDK on a customized OkHttp client, I keep my `anthropic-java` dependency and just add my class. Anything missing?

Yes, the dependency changes too. Before any of this, try the SDK's available network options, since they may cover your need without replacing the default client. If they don't, follow three steps:

1. Put `anthropic-java-core` in your build in place of `anthropic-java`.
2. Take the `OkHttpClient` class from `anthropic-java-client-okhttp`, copy it into your own code, and make your changes to that copy.
3. Construct `AnthropicClientImpl` or its asynchronous counterpart `AnthropicClientAsyncImpl` with the customized client.